**Q: My dispatcher loops over every tool call and builds a `tool_result`. Should web fetch calls go through that loop too?**

Skip them. Web fetch is a server tool: the Claude API fetches the content during the request and inserts the results into the conversation, so your application neither runs it nor returns a `tool_result` for it. Your loop handles only client tools, the ones that your own code executes.

One timing case needs attention. If Claude calls web fetch and one of your client tools in the same group of parallel tool calls, the response comes back with `stop_reason: "tool_use"` before the fetch has run. Run your client tool and send back its `tool_result` blocks, and the API then performs the pending fetch.